**Who has the final say on deprecating or removing MCP protocol features? I assumed the proposal's sponsor decides.**

The sponsor is not the approver. For Model Context Protocol (MCP) specification features, the Core Maintainers approve deprecations, the timing of removals, timeline extensions, restorations to Active, and expedited removals, which shorten the window for an active security risk. They make these decisions under the MCP governance decision process, and their approvals are subject to Lead Maintainer veto. The sponsor has a different job: a Specification Enhancement Proposal (SEP) for a deprecation, extension, or restoration needs one, and for an accepted deprecation the sponsor verifies the author's edits to the draft specification before setting the SEP to `final`.